The token bucket algorithm is the method the Claude API uses for rate limiting. Under it, an organization's capacity is replenished continuously until it reaches the maximum limit. There is no reset at fixed intervals, so used capacity comes back progressively instead of being restored all at once at a set moment. The maximum limit is the upper bound on that refilling.